# How to narrow a spend limit report in Terraform

`anthropic_effective_spend_limits` is the data source in Anthropic's public beta Terraform provider that lists each organization member's effective spend limit and spend as rows in the read-only `items` list. Three optional arguments control how much it returns.

**1. Declare the provider.** Its address is `anthropics/anthropic`.

**2. Choose the periods.** The `period` argument, a List of String, restricts the report to the limit periods that you list. Leave it out to get one row for every period for which each member resolves a spend limit.

**3. Choose the members.** The `user_ids` argument, also a List of String, restricts the report to particular members by tagged user ID, the identifier that begins with `user_`. The list can hold at most 100 entries.

**4. Cap the result if needed.** `max_items` is a Number giving the maximum number of items to fetch. With no value, or with 0, all items are fetched.

```hcl
terraform {
  required_providers {
    anthropic = {
      source = "anthropics/anthropic"
    }
  }
}

data "anthropic_effective_spend_limits" "example" {
  period    = ["monthly"]
  user_ids  = ["user_..."]
  max_items = 10
}
```

Replace `user_...` with a member's actual tagged ID.

**Watch for empty lists.** For both `period` and `user_ids`, an empty list matches nothing. Writing `period = []` is therefore different from omitting the argument, which returns a row for each period that a member resolves a limit for.